**Session volume defaults in the `cma-sandboxes` chart**

The `cma-sandboxes` Helm chart, which runs sandbox pods for self-hosted Claude Managed Agents on Kubernetes, gives every session a 10 GiB volume for `/workspace` by default. The volume's life is not tied to the pod. It remains when the pod goes away, and the session's next message finds the same files. Storage class settings can extend that further: under a reclaim policy of `Retain`, the disk and everything on it outlast any deletion, an uninstall included.